A contractor named Luis has joined a logistics company's backend team. He opened a pull request and asked Claude to keep tending it, but Claude declined and said that a rule forbids `git push`.

Claude Code's `/steward` and `/ship` commands start a watch, meaning Claude's ongoing work on a pull request. On GitHub that work needs `gh`, `git commit`, and `git push`, so a deny rule that forbids one of those commands keeps the watch from starting.

Claude's message names both the forbidden command and the settings that hold the rule, which tells Luis where to look. Someone put that rule there, so he removes it only if that person agrees. If the rule lives in managed settings, he asks his administrator to change it. Once the rule is gone, he types `/steward`, or `/ship` if the message says to run `/ship` again.